The Unreal Engine Skills plugin for Claude Code has built-in safety rules that govern how it operates on Unreal Editor. Its claude.com marketplace listing names three things the rules enforce: saving both before and after bulk changes, serial execution so that game-thread deadlocks are avoided, and compilation wait guards. These rules come with the plugin itself.